Beautiful.ai MCP, the Claude marketplace connector for building and editing presentations in chat, gives several ways to take a deck further once it is made. The presentation can be exported to PDF or to PowerPoint. It can also be shared, or opened in the editor.